A school librarian sent out a questionnaire about reading habits, and replies have started to arrive. She wonders whether the plugin that helps build forms in Claude has anything for the stage after a form goes out, and whether it offers a way to look things up when she is unsure how something works.

The Tally plugin in the Claude marketplace includes three tools, or named operations, that bear on her questions:

```
fetch_submissions
fetch_insights
search_documentation
```

The first two are named for fetching submissions and insights, which is the direction of her question about replies. The third is named for searching documentation, which fits her wish to look things up. They sit in the same list of 24 Tally tools as form-building entries like `create_new_form` and `publish_form`.